**Q: 403 from Opus 5.6, "requires data sharing". Claude Code on Vertex. Fix?**

That 403 means your project isn't confirmed for zero data retention with Claude Opus 5.6, so Google Cloud's Agent Platform (formerly Vertex AI) rejects the request. There are two ways out:

- **Turn on data sharing.** Open the Claude Opus 5.6 page from https://docs.cloud.google.com/gemini/platform/models/partner-models/claude and complete its data sharing step for every location you use. Prompts and responses then go to Anthropic and are retained for at least 30 days.
- **Move to Claude Opus 5.5** if you need zero data retention. Changing the model alone isn't enough. Turn off data sharing and **Enable advanced AI capabilities** everywhere (with Cyber Verification Program access, ask your account team first), get your Anthropic account team's confirmation, and only then set the model to `claude-opus-5-5`.